**Questions and answers: scheduling, follow-ups and extending report-builder**

These answers describe what the report-builder skill in Anthropic's Small Business plugin tells Claude to do.

**Does a recurring report need a separate scheduling command?**
No. Scheduling is a property of report-builder itself. If the owner asked for a cadence, Claude confirms it in a single line, such as "Saved. I'll run this the first Monday of each month."

**What does Claude say once a run finishes?**
It gives one line stating that the report ran and the definition is saved. Then it offers the single most relevant next step, with at most two others nearby. Three offers is the maximum, and one that the owner declined this session is never repeated.

**Which follow-ups can it offer?**
"The weekly pack, on schedule" runs `/report-pack`, which wraps the report in context on a cadence. "How's the business doing?" runs `business-pulse` for the picture around the numbers. "Cash forecast" runs `cash-flow-snapshot` when the report raised a cash question.

**Can the report use a tool that isn't connected or listed?**
Claude offers `build-connector` in that case. It looks in the connector directory first and otherwise connects through Zapier, never hand-building against a raw API. After the connection exists, the tool works in report-builder like any other optional connector and under the same approval gates.

**Where does the skill keep its details?**
It has five reference files. `reference/report_spec.md` holds the spec format with worked examples, and `reference/data_sources.md` maps metrics to connectors with fallbacks. `reference/output_template.md` structures the chat summary and workbook. `reference/saved_reports.md` stores report definitions, appended over time, and `reference/gotchas.md` covers the failure modes that produce confidently wrong reports.